A computer science student is drafting a first contribution to Anthropic's commerce-agents repository: a little Python and a short description of a new capability. He wants to match the house style.

The conventions in the repository's `CLAUDE.md` start with tooling. Code is Python 3.11+ with type hints and `pydantic` schemas. It uses `ruff`, configured by the root `ruff.toml`, and `pytest`, configured by the root `pytest.ini`. Web apps are written in Next.js and TypeScript.

Three more conventions govern descriptions and examples:

- Skill descriptions name the request class, without sample utterances.
- Tool descriptions say when the tool applies.
- Examples stay schematic.

If the student's draft skill description quotes lines that a shopper might type, he removes them and names the class of request instead. A tool description would state the circumstances in which the tool applies.